Ravi is testing a meeting room MCP server while the booking API behind it happens to be down. His call fails, and the MCP Inspector shows only "Error executing tool find_available_rooms". He rereads his inputs several times and finds nothing wrong with them.

When a failed call gives a generic message like this and doesn't say why, the place to look is the MCP server's log. In Ravi's case, the log reads "All connection attempts failed", which points to the unreachable booking API.

Where the log appears depends on how he runs the Inspector. In the web browser, it is in the Inspector's Console tab. On the command line, with `--cli` added after `inspector`, the log appears in the terminal.